The Extensions Track SEP is the proposal that takes a prototyped Model Context Protocol (MCP) extension to the Beta stage. Its author creates it in the main MCP repository and states whether the extension is intended to become Stable or to be promoted to Core, the core specification. Review cannot begin until at least one reference implementation exists in an official SDK. Core Maintainers conduct the review and have final authority over inclusion. Once the SEP is accepted, a PR moves the extension to `specification/beta/` in an `ext-` repository, and a Core Maintainer approves that move.